To keep a Claude Code skill in the conversation rather than in the background, put `background: false` in the skill's frontmatter. The setting relates to a feature from version 2.1.337, which lets a skill that is already running be sent to the background in Desktop sessions, cloud sessions and Remote Control sessions. Third-party providers are excluded. The feature is labelled "Run in background".